**Descriptive file names and domain folders in Skills**

Descriptive naming in an Agent Skill means that a file's name indicates its content, and organizing for discovery means that directories are structured by domain or feature.

| | Good | Bad |
|---|---|---|
| File name | `form_validation_rules.md` | `doc2.md` |
| Directory layout | `reference/finance.md`, `reference/sales.md` | `docs/file1.md`, `docs/file2.md` |

Both practices suit the way Claude works with a Skill, which is to navigate its directory like a filesystem and read files on demand.